Members of a tennis club ask a chat assistant which courts are free. Behind it sit three home-made helpers: one builds a description of the lookup, one unpacks Claude's arguments, and one formats the answer. Every new field means editing all three.

Class-based tool use in the Anthropic Java SDK has a method for each job, all on beta message types. `MessageCreateParams.Builder.addTool(Class<T>)` puts the tool in the request. `BetaToolUseBlock.input(Class<T>)` turns the JSON parameters of Claude's call into an object. `BetaToolResultBlockParam.Builder.contentAsJson(Object)` carries the outcome back.

```java
static class FindCourt {
    public String day;
    public Object execute() { return List.of("Court 2", "Court 5"); }
}

createParamsBuilder.addTool(FindCourt.class);

FindCourt tool = toolUseBlock.input(FindCourt.class);

BetaToolResultBlockParam.builder()
    .toolUseId(toolUseBlock.id())
    .contentAsJson(tool.execute())
    .build();
```

Here `toolUseBlock` is the `BetaToolUseBlock` from Claude's response. `FindCourt` has to be top-level or `static` nested, since Jackson cannot instantiate non-static inner classes.